A translation software company serves Claude to publishers through the US and EU multi-region endpoints on Google Cloud. Its engineer plans two separate encryption keys, assuming each region needs its own.

For Enterprise Frontier Safeguards (EFS), the beta feature (Preview on Google Cloud) that stores retained prompts and responses in the platform's bucket, one Cloud KMS key can serve several regions. An EFS region is a group of endpoints: `us`, `eu`, or `global`. The key is optional. To make one, create a key ring and then the key, choosing a `LOCATION` that fits your data residency rules:

```bash
gcloud kms keyrings create KEY_RING \
  --project=KEY_PROJECT_ID --location=LOCATION

gcloud kms keys create KEY \
  --project=KEY_PROJECT_ID --keyring=KEY_RING --location=LOCATION \
  --purpose=encryption --protection-level=hsm
```

The key can live in the project that calls Claude or in another linked project. Sharing a key doesn't extend to storage, since each region still needs its own bucket.